For months, an agronomist had kept his soil studies in Anthropic's separate science app on his office laptop. When he opened Claude on his home computer, none of his earlier conversations or projects were there, and he worried that they had been lost.

They were still on the laptop. Anthropic's December 2, 2026 changelog entry on Claude Science (beta), which was moving into Claude on the web and desktop app, states that prior work from the standalone Claude Science app stays on the computer or device where the app was used. Chats, projects, and artifacts from the standalone app do not move into Claude on their own. To have any of them in Claude, he would choose what to copy over, and an admin might need to turn that option on.